# The behavioral layer of Tres Finance ERP rules

ERP rules on the Tres Finance platform work in layers, and a transaction can collect different account fields from different matching rules. The `tres-erp-rule-suggestions` skill in the TRES Finance plugin uses the name "behavioral layer" for the rules that decide income and expense accounts. These rules are typically conditioned on tags, the labels that describe a transaction's activity. They carry no wallet conditions and apply across all wallets.

Three kinds of behavioral rule set a single field. A product's DEPOSIT tag sets `income_account` to a liability account. A product's REDEMPTION tag sets `expense_account` to a liability account. An expense tag such as MARKETING sets `expense_account` to an expense account.

Clearing rules form a fourth kind, and they are symmetric. For tags such as SWAP and BRIDGE, the rule assigns `income_account` and `expense_account` to the same account.

Lending is treated separately. The skill says that LENDING LOCKUP/RETURN tags should have their own "Staked Asset" clearing account and should not be lumped with SWAP/BRIDGE. Its stated reason is visibility: a dedicated account shows the assets deployed in lending protocols.

The behavioral layer meets only one of the four requirements that the skill lists under full coverage. Every transaction should hit at least:

1. one inventory rule, either asset-specific or catch-all;
2. one income or expense rule;
3. a fee rule;
4. a gain/loss rule.

Tag rules address the second item. The inventory layer and the fee and gain/loss layer address the other three.